App Attest gives an iOS or macOS app access to any Claude model that is available to all customers. It doesn't extend to relaxed safeguards or to models that need special access, such as Claude Mythos models. Since anyone can install the app, the restriction holds even when the developer's organization has that access through the Cyber Verification Program or a similar program.